# Reference: test and lockfile scripts in anthropic-sdk-java

Contributors to the Anthropic SDK for Java use helper scripts in the `scripts` directory of the anthropics/anthropic-sdk-java repository. The entries below cover testing and dependency locking.

## `./scripts/test`

This script runs the tests. Most of them need a mock server, which is generated from the OpenAPI spec, and the script starts one and shuts it down when it finishes. No spec path has to be passed, since the spec URL comes from `.stats.yml`. Usually nothing needs to be set up beforehand. If the contributor has already started a mock server, the script detects it and reuses it.

## `./scripts/mock`

This script starts the mock server by hand, in the foreground. Starting the server yourself is the way to keep it running across several test runs.

## `./scripts/mock --daemon`

With `--daemon`, the server runs in the background on 127.0.0.1:4010. A session of repeated runs against one server looks like this:

```sh
$ ./scripts/mock --daemon
$ ./scripts/test
$ ./scripts/test
```

## `TEST_API_BASE_URL`

This is a setting, not a script. Set it to run the tests against something other than the mock server.

## `./scripts/lock`

This script regenerates the `gradle.lockfile`s, the checked-in files that pin each module's resolved dependency graph. Run it after changing dependencies, then commit the updated `gradle.lockfile`s alongside the dependency change.